**Q: I told Claude I had a "Cardputer" and it asked whether I meant the Adv. Surely m5-onboard's detection script can read that off the hardware?**

It can't before the UIFlow firmware is flashed. According to the m5-onboard skill in the cwc-makers plugin, the M5Stack Cardputer and Cardputer-Adv both use an ESP32-S3 and present the same native USB-JTAG vendor ID (VID), and there is no pre-flash I2C probe, so `detect.py` has no way to distinguish them at that point.

The answer matters because the two models share a form factor but take different firmware images, and flashing the wrong one boot-loops the device. For that reason the skill instructs Claude to ask whenever a user says "Cardputer" without "Adv".